Selecting **Always allow** so that Claude can load a connector's skill stores a record for that user: the connector ID plus the skill's name and version. On Claude Enterprise, this approval is encrypted with Anthropic's key, even with customer-managed encryption keys (CMEK) in place. So is the cached list of each connector's skills, made up of frontmatter like name and description and the files' paths, sizes and hashes. Both apply when an owner has turned on skills from connectors.